Relaxing a limit is the user's decision alone in the `/claude-api latency-optimize` workflow. When a Claude application's latency target can't be met inside the chosen cost and quality limits, the workflow says so plainly and shows what loosening each limit would buy. Those gains are measured where the testing budget allowed it, and labeled as estimates everywhere else.